The last patient finished weeks ago, and a clinical development director asks why the final analysis has not started. His data manager points to the data management rules in their protocol, drafted with the clinical-trial-protocol skill from Anthropic's anthropics/life-sciences GitHub repository.

Under the skill's guidance for Section 10.9, the database is locked for analysis after all queries are resolved and monitoring is complete. A query is a question raised about an entry. The system generates automated queries for missing or inconsistent data, and monitors raise manual queries during monitoring visits. The site either corrects the data or provides an explanation. A monitor or data manager then closes the query after review. While queries remain unresolved, the condition for locking is unmet.

The guidance also places a check at the start of the database's life: user acceptance testing takes place before go-live.